An interface that shows an agent's progress live needs events as they occur. Claude Managed Agents delivers them by streaming: once a session exists, the client opens an SSE connection for it and reads the agent's output in real time. This is the primary way of getting that output, and the endpoint is:

```
GET /v1/sessions/{id}/events/stream
```

SDK users reach a session's stream through `sessions.events.stream()`, which is preferable to hand-written HTTP.